**Doesn't Anthropic pull fresh signing keys from my cluster by itself? I pasted them in once, and federated Claude API auth has since stopped working.**

Not when the keys were pasted. That is `inline` JWKS mode for a Workload Identity Federation (WIF) issuer: Anthropic validates signatures with the key set (JWKS) you registered and never tries to reach the `issuer_url`. A JWKS key mismatch is the most common Kubernetes-side reason a WIF token exchange fails, and with `inline` keys it follows a rotation of the cluster's service account signing key.

Refetch the keys from inside the cluster:

```bash
kubectl get --raw /openid/v1/jwks
```

Then update the federation issuer with the contents of the returned `keys` array, leaving out the `{"keys": [...]}` wrapper. Exchanges fail with a signature error until the new keys are registered.